To learn what language its staff write prompts in, a multinational furniture retailer runs language detection over Claude Code user messages. The Warsaw team comes out as mostly English, which surprises everyone who has worked with them.

The repository's English `CLAUDE.md` is being counted. In Compliance API transcripts of local sessions, which Claude Enterprise organizations fetch for sessions on users' machines, project instruction files such as `CLAUDE.md` appear as ordinary user-role content. Skill content appears too when the client sends it as message content, and it isn't distinguished from other user text.

A message with `"role": "user"` is therefore not always something a person typed. Since the transcript doesn't set this material apart, the developer needs their own filter, for example comparing user `text` blocks against the company's known instruction files and skills and dropping matches before running detection.